**`agent.tool_result` event (Managed Agents, Amazon Bedrock, beta)**

`agent.tool_result` is the result of a tool call that the service ran or ended itself in a Managed Agents session on Amazon Bedrock. Examples are a memory tool call and a built-in tool call that was interrupted or denied. The event includes `content`, the boolean `is_error`, and `tool_use_id`, which is the id of the `agent.tool_use` event it corresponds to. Its object is named `BetaManagedAgentsBedrockAgentToolResultEvent`.